Retrieving a linked social studies lesson does not replace standards grounding. After a URL fetch, skipping Step 2 (Ground in standards) counts as "the same critical failure as skipping it for an uploaded lesson." A broken link is no excuse to make a lesson up either: Claude is to report the failed or unusable fetch plainly and request pasted text or an uploaded file. Both warnings belong to Scenario B2 of Anthropic's `k12-lesson-differentiation` skill.